**Q: My request got refused and I want to rerun it on a different Claude model. Do I really have to pay to cache the whole conversation again?**

Not if you use fallback credit, a beta feature of Claude Platform built for this case. It lets you retry a refused request on another model without paying to cache the conversation twice. You turn it on with the beta header value `fallback-credit-2026-07-01`. When a request that carried this beta is refused, the refusal can include a credit token, which you send with the retry. The tokens that the refused request read from its cache are then billed at the new model's cache read price instead of its cache write price.